`.text()` appears twice in the chain that reads structured outputs from a `StructuredMessage<T>` in the Claude Java SDK. The first use, inside `flatMap`, picks out the text blocks of the response content. After `findFirst().orElseThrow()`, the last `.text()` returns the parsed object of type `T`, such as a `ContactInfo` built from the schema-following JSON that Claude produced.

```java
StructuredMessage<ContactInfo> response = client.messages().create(params);
ContactInfo contact = response.content().stream()
    .flatMap(block -> block.text().stream())
    .findFirst().orElseThrow().text();
```